**Q: I'm partway through drafting a protocol with the clinical trial protocol skill from anthropics/life-sciences and I have to stop for the day. I assume that means starting over from the beginning tomorrow?**

No, you can pick up where you stopped. The clinical-trial-protocol-skill is designed for interruptions: it saves all progress in waypoint files, which are the JSON and markdown files it keeps in the `waypoints/` directory. You can resume at any time by restarting the skill. On restart, the workflow automatically detects which steps are already complete and continues from the next one. The skill's instructions describe the intended outcome of a user interruption as "No data loss."